**Front-end prototype fails against the Claude API**

A developer builds a chat widget whose browser code sends requests straight to `api.anthropic.com`, and the API refuses them. One cause worth checking is the organization's data arrangement. Browser calls of this kind are cross-origin (CORS) requests, and the Claude API turns them away for any organization with zero data retention (ZDR, here meaning Legacy ZDR). The remedy is to move the call to a server that the organization runs, so the widget contacts that server instead of Anthropic's API.